A developer who has sent Claude a first request and can read Python code has the basic preparation needed. Anyone not yet familiar with tool calls or the agent loop can learn them in Claude Platform 101, since the agent lessons take that knowledge for granted. With this background, the developer is ready for the Claude Academy course on giving Claude the right context.